**`create_subagents` in the Claude Cookbook latency multi-agent recipe**

`create_subagents` is the lead agent's client-side spawn tool in the Python Claude Cookbook recipe "Multi-agent teams under latency pressure and budgets". It starts helper agents that work in parallel and returns their ids immediately. Each helper receives `base_instruction` plus its own entry of `per_helper_instructions`, has the same task tools as the spawner, and reports its findings back on finishing. Both parameters are required. `MAX_HELPERS` is 4 in the recipe. These are the input properties:

```python
{
    "base_instruction": {"type": "string"},
    "per_helper_instructions": {
        "type": "array",
        "items": {"type": "string"},
        "minItems": 1,
        "maxItems": MAX_HELPERS,
    },
}
```